**Q: Editing a WeInc site from Claude: what can I change, and can I roll it back?**

The WeInc connector lets you change a site by chatting with Claude. You can reword a headline, update your hours, rename a service or translate the site. You can also add things: a service, a product, a question, or a WhatsApp or Call button.

Rolling back is covered, because every change stores an undo point. Bigger design changes take a different route. They open in the WeInc editor with your request already in place, ready for you to confirm.